**Q: I'm new to Zoom's API. I figured one broad scheduler scope would cover all the Scheduler calls in my app, so I can set it once and move on. Is that how it works?**

That assumption doesn't match what the Zoom plugin's Scheduler reference says. The file, `references/scheduler.md` in the rest-api skill of the partner-built Zoom plugin for Claude, notes that scope names for the Zoom Scheduler API are defined per operation and frequently use granular scope names. Its advice is to check the Zoom API Hub operation page for the exact scopes before implementation. If your app calls `list_availability` and `insert_schedule`, for example, look up each of those operations on API Hub. The reference's endpoint tables give method, path, summary and operation ID, with no scope column.